Staff at an engineering consultancy already sign in to everything through the company's identity provider in a browser. In Claude Desktop on 3P, though, they get a device code when the app fetches their settings from the bootstrap server, the HTTPS endpoint that returns per-user configuration. Their administrator, Wei, wants the familiar sign-in.

The device code appears because `bootstrapOidc` is unset: the bootstrap sign-in then uses a device code on the bootstrap server's own origin. Setting `bootstrapOidc` ("Bootstrap OIDC parameters", an object, since version 1.10628.0) names the organization's OpenID Connect identity provider. The user signs in through a browser, and that token is sent as Bearer to the bootstrap server.

```json
{ "clientId": "claude-desktop-app", "issuer": "https://idp.example.com" }
```

Wei sets this value in the local configuration file or an MDM profile, where it must be one JSON string. The Admin Console and bootstrap responses cannot set it.